**MCP Tasks for human-in-the-loop workflows**

MCP Tasks, the Model Context Protocol extension for asynchronous operations, suits workflows in which a person takes part. Approval gates, review steps and any operation that pauses for user confirmation fit this pattern. At the pause, the task's status moves to `input_required`, and the client presents the server's request. The client submits the response with `tasks/update`.